Priya runs IT for a small architecture firm, and she is about to write the configuration for the Slack channel where the design team talks to Claude. Before she starts, she wants to know which knobs a single channel actually has.

The Anthropic Terraform provider, in public beta, manages a Slack channel set up for Claude Tag through the `anthropic_beta_claude_tag_slack_channel` resource. Its required `settings` block holds the channel's own settings and offers six optional attributes: `enabled`, `environment_id`, `guest_policy`, `instructions`, `model` and `reply_mode`.

Optional does not mean untouched. If she leaves out any of the first five, Terraform clears the stored value so that it is inherited, and the old value cannot be restored. Only `reply_mode` keeps its current value when omitted. A minimal block uses two of the six:

```terraform
settings = {
  enabled      = true
  instructions = "Keep replies short."
}
```